**Permission mode for a scheduled task**

The permission mode of a Claude Code Desktop scheduled task belongs to that task alone, and you can set it while creating or editing the task. Allow rules from `~/.claude/settings.json` apply to scheduled task sessions as well. A run can still stall on a permission prompt, and the place to answer that prompt is the session the run started.